"Not account-specific — reproduced on test account" is the kind of line that records what has already been ruled out in a bug escalation; reporting identical behavior in Chrome and Firefox does the same job. Reproduction steps should also carry evidence (screenshots, exact error text, network logs, console output), say whether the bug occurs always, intermittently or only under certain conditions, and list the browser, OS, account type, feature flags and plan level. These practices appear in the customer-escalation skill of Anthropic's customer-support plugin, in the anthropics/knowledge-work-plugins repository.